**Q: Part of my Claude Desktop zip import shows "Not allowed by your organization." Do I have to make a whole new export?**

No, the same zip file works. In Claude Desktop connected to Claude for Government, this message means your organization doesn't allow that kind of data. Skills, plugins, and scheduled tasks, for example, each import only if your organization allows that kind.

If you need the data, ask your administrator to allow it. Once that's done:

1. Restart Claude Desktop.
2. Import the same zip file again.
3. When Claude Desktop asks whether the file is your own export, click **Import as my own**.

The other choice, **Import sessions only**, is for a file that someone else made.